A swim club's volunteer developer maintains a meet-results summarizer from a Windows PC. His working PowerShell window points Claude traffic at a gateway, and he wants to sign out without that gateway seeing his login and without disturbing the window.

From version 2.9.0, Anthropic's `ant` CLI revokes tokens at logout as well as deleting them. It does so at the profile's saved `base_url`, or else at `ANTHROPIC_BASE_URL`, so a proxy or gateway named in that variable would get the tokens. The usual `env -u ANTHROPIC_BASE_URL` prefix isn't available, because PowerShell has no `env` command. The PowerShell form is:

```powershell
$env:ANTHROPIC_BASE_URL = $null; ant auth logout
```

He should open a new window for it. The assignment clears the variable in whichever window runs it, so using a fresh one leaves the working window's setting in place.